A web agency maintains sites for a dozen restaurants, one GitHub repository each. Its developer plans to keep a single agent workspace open all day and swap the code in and out as requests arrive: unplug the pizzeria's site, plug in the noodle bar's.

GitHub access in Claude Managed Agents (beta) does not work that way. Repositories are attached for the lifetime of the session that mounted them, so a different set of repositories requires a new session. On an existing session she can list repository resources and rotate their tokens, but she cannot change which ones are mounted.

The fitting design creates a session per job. In Python, with an SDK `client`, an `agent` and an `environment`:

```python
session = client.beta.sessions.create(
    agent=agent.id,
    environment_id=environment.id,
    resources=[
        {
            "type": "github_repository",
            "url": "https://github.com/org/noodle-bar",
            "authorization_token": "ghp_your_github_token",
        },
    ],
)
```

GitHub repositories are cached, so later sessions on the same repository start faster.